**What must sit beside a connector's existing login options**

Suppose a product's login page already offers a few ways in, and the developer wants Claude users to create accounts through the product's remote, Verified MCP connector. Under the beta option for signing in with Claude, that login page, served by the connector's authorization server, cannot stay as it is. One more choice has to be placed alongside the existing ones: a Claude button. During the OAuth app's testing stage, only test users should see this addition.